**Managed settings in Claude Code**

Managed settings are Claude Code settings deployed by an administrator. A user's local config cannot override them. Anthropic's June 18, 2026 article "Steering Claude Code" presents them as going further than a blocking hook and calls them the only way to enforce a deterministic, organization-wide guardrail, meaning a restriction enforced by the system rather than by an instruction to Claude.